**What goes into the notice that the `ncr-writeup` skill drafts when bad parts have shipped to a customer?**

The `ncr-writeup` skill in Anthropic's Claude for Manufacturing plugin calls this case an escape, and it lists five things for the notification draft:

- The part, revision, quantity shipped and the shipments involved.
- The nonconformance, described in plain terms against the cited requirement.
- What the customer is being asked to do, which is usually to quarantine the receipt and confirm whether any parts have been installed or shipped on.
- What the plant is doing about it and when the customer will hear next.
- The reference of the nonconformance report (NCR).

The notification deadline goes at the top of the draft, and a quality owner must approve the draft before it is sent.